Helen coordinates marketing for a regional bike-touring company whose site runs on Webflow. She has one afternoon a week for the website. She wants to know what to fix first and how to confirm each fix worked, and she would rather not sign up for another service.

According to its Claude marketplace listing, the Webflow SEO & Lead Generation – Automations.app plugin fits those conditions. The listing says the plugin audits a Webflow URL and returns prioritized fixes and a verification plan without needing an account. Helen can spend her afternoon on the highest-priority fixes and then follow the verification plan to check them.

The listing also carries a caveat: results may end with optional promotion for Automations.app or Poptin services. If Helen sees those names at the close of her audit results, that part is the promotion the listing warns about, and it is optional.